**Why a copied `url` entry fails in Claude Code**

A remote MCP (Model Context Protocol) server entry copied from another client's settings may contain nothing but an address:

```json
{"url": "https://mcp.example.com/mcp"}
```

Claude Code cannot use this as written, because it reads an entry that names no transport as a local stdio server. The repair is one added key, `type`, whose value matches the endpoint: `http`, `sse`, or `ws`. For an HTTP endpoint, the corrected entry reads:

```json
{"type": "http", "url": "https://mcp.example.com/mcp"}
```

Make the change before passing the object to `claude mcp add-json`.